**Q: My MCP SEP was accepted. Do the SDKs have to implement it before it's done, and what do I still owe?**

SDK implementations are not required for a Model Context Protocol (MCP) Specification Enhancement Proposal (SEP) to reach Final. As author, you add these to the same pull request: the specification prose, the `schema.ts` changes with regenerated output, a changelog entry, and any required documentation edits (a deprecation calls for the four edits listed under Deprecating a Feature). The reference implementation gets completed where it lives, whether that is an SDK branch, a fork or a standalone repository. If yours is a Standards Track SEP with observable protocol behavior, its conformance scenario and `sep-NNNN.yaml` also have to be merged.